`Team.ReadBasic.All` and `Channel.ReadBasic.All` are optional read scopes for the local Microsoft 365 connector in Claude Desktop. They let the connector list the user's teams in Microsoft Teams and the channels of those teams. The purpose is to find the IDs that the connector's channel-message tools take. Neither scope belongs to the standard read set, so an administrator adds them in the connector's `scope` field and consents to them on the app registration.